`stop_reason` checking drives a hand-written agentic loop, the code that keeps calling the Claude API until Claude stops requesting tools. While `response.stop_reason == "tool_use"`, the code runs the requested tools, appends the assistant content and the tool results to `messages`, and calls the API again. In this Python SDK example, `run_tool` is the developer's own function for executing a tool by name:

```python
while response.stop_reason == "tool_use":
    tool_results = []
    for block in response.content:
        if block.type == "tool_use":
            result = run_tool(block.name, block.input)
            tool_results.append(
                {
                    "type": "tool_result",
                    "tool_use_id": block.id,
                    "content": json.dumps(result),
                }
            )
    messages.append({"role": "assistant", "content": response.content})
    messages.append({"role": "user", "content": tool_results})
    response = client.messages.create(
        model="claude-opus-5-6", max_tokens=1024, tools=tools, messages=messages
    )
```